**Agent tool configuration for an untouched `read_only` directory**

The `bash` tool, custom tools and MCP servers are what you restrict when the on-disk copy of a read-only memory store must stay as downloaded. In a Claude Managed Agents self-hosted sandbox (beta), `access: "read_only"` already makes `write` and `edit` refuse changes. Two further steps close the remaining routes: disable `bash` for that agent, and give the agent no custom tool or MCP server that writes to the sandbox's filesystem. A read-only volume mount is not a substitute, because it makes the worker fail the work item.